**Briefing for plant supervisors: the Morning Plant Pulse**

*What it is.* `morning-plant-pulse` is a skill in Claude for Manufacturing, a plugin in the `anthropics/claude-plugins-official` repository. Overnight it runs Chain 3, `data-consolidate` → `daily-production-report` → publish, so the report is waiting before the morning meeting. The skill puts the manual alternative at sixty to ninety minutes of a supervisor's time, spent assembling the page from the same four or five exports.

*How to call it.* Say "run the morning pulse," "do the overnight report," "morning plant pulse" or "update the operations dashboard." Scheduling the daily production run also brings the skill into use.

*Where to look.* Your site has one Operations Command Center dashboard, showing a 14 and 30 day trend. The first run creates it and every later run updates that same dashboard, so nobody has to save over yesterday's page. To find it, the skill checks the stored URL on the `## Dashboards` line of the Open work page, then tries an exact-title lookup, and makes a new one only when both come up empty.

*How to read a lockout line.* Treat it as an instruction to act. It is not a report of the machine's status. The skill tells Claude to write "lock it out" on the page and in any summary or message. The phrases "it is locked out" and "keep it locked out" are allowed only when a person or a record says that the machine is locked out, and the lockout lines stay on the page even then.